The material-contract-schedule skill in Anthropic's claude-for-legal corporate-legal plugin tells Claude to flag three edge cases for human decision while applying a purchase agreement's Material Contract definition. The first is a contract just under the dollar threshold that is important to the business. The second is a contract that meets a prong, one of the definition's conditions, but is being terminated anyway. The third is oral agreements or side letters that may or may not count.